**Q: I've made a vault for Managed Agents and now want to put a credential in it. I looked for `client.beta.credentials` and came up empty. What am I missing?**

Credentials are nested under vaults. In the Anthropic TypeScript SDK, the beta namespace is `client.beta.vaults.credentials`, and both creating and listing take the vault's ID as the first argument:

```ts
// POST /v1/vaults/{vault_id}/credentials
client.beta.vaults.credentials.create(vaultID, { ...params })

// GET /v1/vaults/{vault_id}/credentials
client.beta.vaults.credentials.list(vaultID, { ...params })
```

`create` adds the credential and returns a `BetaManagedAgentsCredential`. `list` sends GET to that same path and returns `BetaManagedAgentsCredentialsPageCursor`, a cursor page of the credentials in the vault you named.